A retired bus dispatcher has a business idea that friends keep praising, yet she assumes that making software is for other people. Michele Catasta, President and Head of AI at Replit, describes meeting people in this position. "I'm approached by people who didn't even feel the permission to create software in their life," he said in Anthropic's Replit case study. "They always had an amazing business idea. Now they're doing that 0 to 1, complete in Replit." Replit's leadership kept seeing that people with business ideas did not see themselves as software developers and did not try to learn. Replit, a software creation platform whose AI agent is powered by Claude, answers this by letting a non-technical user describe the application in plain English while the agent builds it.